In Claude Code's `dontAsk` permission mode, these calls are denied at the point where you would otherwise see a prompt:

- Calls that match your explicit `ask` rules.
- The built-in `AskUserQuestion` tool, even if your allow rules match it.
- Connector tools your organization set to `ask`, in sessions where that setting reaches Claude Code.
- MCP tools marked `_meta["anthropic/requiresUserInteraction"]`, because their approval card needs an answer this mode can't collect.